**Q: Hi all! My Claude Haiku 5.5 chats get really long. How big is the hit if I touch effort or the system prompt late on?**

About ten times a plain cache read or more, in Anthropic's October 2026 Messages API test. The cached conversation held about 101,000 tokens, and requests over 100,000 prompt tokens fell under Claude Haiku 5.5's long context prices. The prompt side of one request at list prices, with the 5-minute cache and adaptive thinking, came to $0.005 for reading the conversation from the cache, $0.052 after a top-level effort change, and $0.063 after a system prompt edit. That edit can also get a 400 error on the Claude API when the request sends an earlier thinking block back.